# Postmortem template in practice: a retry loop that never ended

This illustrative incident involves a client of the Compliance API, the `/v1/compliance/*` endpoints of Claude Platform. The client used a general-purpose HTTP library rather than the Anthropic SDK.

**What happened.** One request returned 500, and the library sent it again and again. Each attempt produced the same 500.

**Root cause.** The response carried `x-should-retry: false`. The Compliance API sets that header on a 500 when the failure is deterministic, meaning that another attempt cannot change the result. The library's policy was to retry any 5xx, and it never read the header. The Anthropic SDK would have stopped without extra code, because it honors the header automatically.

**Corrective actions.**

1. Suppress the retry whenever `x-should-retry` is `false`.
2. Keep retrying a 500 that lacks the header. It is transient, so wait 1 second, then double each wait up to a ceiling of 60 seconds.
3. Apply the same schedule to 502, 503, 504, and 529.
4. Route four kinds of 503 away from that schedule:
   - the few local session 503s that stem from an organization's settings or encryption key rather than load (local sessions run on users' machines);
   - `error.details.error_code` equal to `deletion_not_run`, with `x-should-retry: false`;
   - the code `organization_data_location_unknown`;
   - a 503 from the Security posture endpoint, which can keep recurring for one organization.

**A related gap found in review.** The client recorded every 503 on a delete as "nothing happened." For project and file deletes in the new projects experience, a 503 with no error code supports no such conclusion: some or all of the delete might have run. The client now retries that case the way it retries after a timeout.